Mei added an undo button to her writing tool that restores files after the agent edits them. When the undo fails, her code looks for a fixed opening phrase in the error, trims it off and shows the rest. After an upgrade the match stopped working, and her fallback message appears instead.

The button calls `rewindFiles()` in the Claude Agent SDK for TypeScript. Release 0.3.337 changed the error of a failed `rewindFiles()` to hold the reason alone, without "Failed to rewind: " in front.

Mei can delete the trimming step and display the error text as it comes, adding her own lead-in if she wants one. Any test or log filter of hers that searches for "Failed to rewind: " needs updating as well, since errors from 0.3.337 onward lack that prefix.